The description of the tres-cost-basis skill, part of the TRES Finance plugin for Claude Code, sets out when it should trigger. The listed topics are cost basis, realized or unrealized gains and losses, COGS, inventory lots, tax lots, reevaluation, impairment, fiat value overrides, spec-ID rules, and financial issues such as negative balance or missing fiat. Anything related to how the user's crypto assets are costed also counts. Sample phrases include "calculate cost basis" and "change strategy to LIFO".